A designer named Jonas is sketching a dialog for a catering firm's internal app. The dialog appears when a connected tool server asks the user for something, and he needs to know how many buttons to draw.

Three will cover it. In the beta Managed Agents API on Amazon Bedrock, an MCP server can make a request to the person who created the session, called an MCP elicitation request. The answer to it is an MCP elicitation response, which is one of three variants:

```
BetaManagedAgentsBedrockMCPElicitationResponse = BetaManagedAgentsBedrockMCPElicitationAccept or BetaManagedAgentsBedrockMCPElicitationDecline or BetaManagedAgentsBedrockMCPElicitationCancel
```

Jonas maps his buttons one to one. Accept produces `BetaManagedAgentsBedrockMCPElicitationAccept`, decline produces `BetaManagedAgentsBedrockMCPElicitationDecline`, and cancel produces `BetaManagedAgentsBedrockMCPElicitationCancel`. Decline and cancel are separate variants, so his design keeps them as separate choices.